At a car wash chain, the membership chat has just run the plan-price function that Claude requested. The developer's draft packs the answer into a message with an invented role and a freshly generated random identifier.

Both choices should change. With client-side tool use on the Claude API, the application runs the tool and returns its output in a message whose role is `"user"`. The `content` is a list holding a `tool_result` block, and that block's `tool_use_id` is copied from the `id` of the `tool_use` block in which Claude asked for the tool. Anthropic's Python support chatbot for `claude-opus-5-6` builds it like this:

```python
tool_use_id = tool_use.id

self.session_state.messages.append(
    {
        "role": "user",
        "content": [
            {
                "type": "tool_result",
                "tool_use_id": tool_use_id,
                "content": f"{result}",
            }
        ],
    }
)
```

The f-string turns `result` into text. This message comes right after the assistant message containing Claude's response content, and the history then goes back to the API.